**My agent's conversation has become very long, and Claude's cache diagnostics now says `unavailable` where I expected `messages_changed`. Why?**

You may have reached the comparison horizon. Cache diagnostics compares a Messages API request with the one named by `previous_message_id` and normally reports the first point of divergence. In very long conversations where the only change is deep in the message list, the result might be `unavailable` in place of a precise location. The request itself was processed normally.

Length is not the only cause. `unavailable` also appears when `model`, `system` and `tools` match but another prompt-affecting parameter differs: `tool_choice`, `thinking`, `context_management`, `output_config`, `output_format`, or the set of active `anthropic-beta` headers. Check that those stayed constant across the conversation.